A courier company's label-printing service sets `tool_choice` so that Claude must call a tool on every shipment, and its cost model needs the matching fixed token count for each Opus version it might run.

The Claude API adds a tool use system prompt to any request that provides tools, and `tool_choice` values `any` and `tool` share one count per model. That count is 406 tokens on Claude Opus 5, 410 on Claude Opus 4.8, 804 on Claude Opus 4.7, 589 on Claude Opus 4.6 and 588 on Claude Opus 4.5.

No `any`/`tool` figure is listed for Claude Opus 5.6 or Claude Opus 5.5, so the developer should leave those cells unfilled rather than borrow a neighbor's number. The listed counts exclude tool definitions and the `tool_use` and `tool_result` blocks, which add their own tokens to each request's total.